# How to stub UI calls when testing a Claude Code mod

A test run with `claude plugin test` has no session, so stubs registered with `on` answer the mod's `$.ui` calls.

**1. Answer the calls that return nothing.** Use `() => ({ value: undefined })` for `$.ui.toast`, `$.ui.log`, `$.ui.status`, and `$.ui.close`. The same stub serves `$.command.register`, `$.tool.register`, and `$.store.set`. Toast and log stubs can read the message from `e.text`.

**2. Answer the calls that report an outcome.**

```typescript
on('ui.open', () => ({ value: { isPlaced: true } }))
on('ui.copy', () => ({ value: { isCopied: true } }))
on('ui.notify', () => ({ value: { isSent: true, channel: 'terminal_bell' } }))
```

A notification's text is `e.text` and its title is `e.title`.

**3. Answer questions through `tool.call`.** A `$.ui.ask` question arrives as a call to the `AskUserQuestion` tool:

```typescript
on('tool.call', ($, e) => ({ result: { answers: { [e.questions[0].question]: 'Run it' } } }))
```

Inspect `e.tool` first when the mod also passes on other tool calls.

**4. Decide whether `ui.render` needs a stub.** If the mod's `ui.render` hook returns `next(e)`, such as when it draws nothing while Claude is idle, the mount succeeds without one. Versions before Claude Code v2.1.321 fail with `no implementation for ui.render` unless the stub exists. To pick the element that `next(e)` returns, supply it as plain data:

```typescript
on('ui.render', () => ({ type: 'Text', props: {}, children: ['drawn by Claude Code'] }))
```

Where the site can draw that element, `ui.find({ type: 'Text' })` returns it once the hook has returned `next(e)`. When the site is the band, on v2.1.323 or later, give `on` a second argument naming the mod, such as `{ plugin: 'my-mod' }`. Otherwise the stub doesn't answer the mod's `next(e)`.